A platform engineer, Sofia, keeps an inventory table of everything her automation creates. She is adding a step that attaches a certificate authority's certificate to a tunnel, and she wants to define the table's columns before she runs it.

The Create Tunnel Certificate endpoint of the Claude API (`POST /v1/tunnels/{tunnel_id}/certificates`) returns a `BetaTunnelCertificate` object, which describes a CA certificate attached to a tunnel. It has seven fields: `type`, which is always `"tunnel_certificate"`, plus `id`, `archived_at`, `created_at`, `expires_at`, `fingerprint` and `tunnel_id`. A 200 response has this shape, shown with placeholder values:

```json
{
  "id": "id",
  "archived_at": "2019-12-27T18:11:19.117Z",
  "created_at": "2019-12-27T18:11:19.117Z",
  "expires_at": "2019-12-27T18:11:19.117Z",
  "fingerprint": "fingerprint",
  "tunnel_id": "tunnel_id",
  "type": "tunnel_certificate"
}
```

Sofia's columns for `archived_at` and `expires_at` must allow nulls. The Tunnels API is in research preview, requires `anthropic-beta: mcp-tunnels-2026-06-22`, and may change without a deprecation period.